**Just got handed the EFS rollout. What does our side own once it's running?**

Two things: storage and case review. Enterprise Frontier Safeguards (EFS), in beta, needs customer-owned storage, a bucket in your own cloud account that receives Sealed Safety Data. That data is prompts, responses, and model reasoning, encrypted in Anthropic's format, and your team can't read it. Your cloud provider bills that storage as usual.

The second job is Safety Cases, the flagged cases that automated safety monitoring finds. Anthropic sends them, and your people receive, investigate, and respond, because Anthropic Human Review is always off under EFS. EFS is not a HIPAA-eligible service, so do not send protected health information to a workspace that uses it.